**A second reference for better-looking front ends**

Developers steering Claude Opus 4.5 or Claude Opus 4.6 away from generic web design have more to consult than Anthropic's sample system prompt snippet, the one wrapped in `<frontend_aesthetics>` tags. A full skill definition on the same subject can be read at this GitHub address, inside the `anthropics/claude-code` repository:

```text
https://github.com/anthropics/claude-code/blob/main/plugins/frontend-design/skills/frontend-design/SKILL.md
```

That file defines the frontend-design skill.